**Doesn't Claude have to call `wait` when a tool hasn't finished?**

*Two slow jobs were going. One came back, Claude summarized it and called nothing, though the second was still marked running. Bug in my wait tool?*

That is expected with async tools on the Claude Messages API. Calling `wait` is one way for Claude to hold for a result, and ending its turn is another. It might end the turn to report on one call while another runs, as in your case, or to answer the user.

Such a response has a `stop_reason` of `end_turn` and contains no tool call. It is a normal step in the conversation and doesn't mean the work is over. The second call stays running, and you send its `tool_result` in a new `user` message when it's ready.